# Code review: icons for an MCP App server in Claude

The pull request adds icons for two MCP Apps, interactive interfaces shown inside Claude conversations. The server uses version 1 of the MCP TypeScript SDK. Its description says that the tools will be titled "Claude Board" and "Calendar", and that per-app icons will follow through `registerAppTool`.

```ts
import { readFileSync } from "node:fs";
import { McpServer } from "@modelcontextprotocol/sdk/server/mcp.js";

const icon = {
  src: `data:image/svg+xml;base64,${readFileSync("icon.svg").toString("base64")}`,
  mimeType: "image/svg+xml",
};

const server = new McpServer({ name: "board", version: "1.0.0", icons: [icon] });
```

**Placement: approved.** An inline `data:` URI in the `icons` list is correct, and the `initialize` result will hold the icon in `serverInfo.icons`.

**Format: change required.** Claude strips an inline SVG entry out of `serverInfo`. The accepted forms are `data:image/png;base64,` and `data:image/jpeg;base64,`:

```ts
const icon = {
  src: `data:image/png;base64,${readFileSync("icon.png").toString("base64")}`,
  mimeType: "image/png",
};
```

**Title: change required.** A declared icon shows only when the tool's title contains neither Claude's name nor Anthropic's name, so rename "Claude Board" to "Board". A custom connector's name follows the same rule.

**Connector: please confirm.** It needs a Verified listing, or it has to be a custom connector whose address matches no directory listing.

**Per-app plan: won't work on this version.** A per-app icon goes in an `icons` list on the tool that opens the app, within the `tools/list` result, and Claude uses it ahead of the server's icon. Version 1 (`@modelcontextprotocol/sdk`, the one the quickstart uses) sends no tool `icons` through `registerTool` or `registerAppTool`. Either keep the single `serverInfo` icon for both apps or answer `tools/list` directly. Version 2 (`@modelcontextprotocol/server`) does send them through `registerTool`, and through `registerAppTool` in JavaScript.

Declared icons aren't available in every organization or conversation, so test where they are offered.